At month's end, the owner of a funeral-home obituary drafting tool tallies each home's AI usage in a spreadsheet and adds it to their invoices by hand. With Linked billing, in beta on the Claude API, each customer instead pays for the Claude usage in the product through its own Claude organization.

Funeral homes can't link on day one. The owner first sets up the app once in the Claude Console, and a finished app has:

- a client ID
- client authentication, which proves that requests to Anthropic's authorization server come from the app
- an operator service account, the non-human account that bills linked customers
- a default workspace, where requests using a customer's own access token run
- a decision on whether to get refresh tokens

This setup is done one time for the app, before any customer links.